The ticket reads only "modernize the math sandbox," and it lands on a new hire at a solar installation company. The quoting app has Claude estimate panel output by running code, through an old Python-only setup that nobody has touched since it shipped.

The setup is the legacy version of the Claude API's code execution tool, and upgrading it has two parts. First, change the tool type in each request:

```diff
- "type": "code_execution_20250522"
+ "type": "code_execution_20250825"
```

Second, if the app parses responses programmatically, go through that handling. After the change, the API stops sending the earlier blocks for Python execution and sends new response types for Bash and file operations: `bash_code_execution_result` and `text_editor_code_execution_*_result`. The quoting app extracts numbers from result blocks, so the second step applies to it. The beta header `code-execution-2025-05-22` is no longer required on the current version.